Status, frequency, amount and date are the four filters available when a Pine Labs merchant reviews recurring payments through Claude. They come with the review of subscription plans, subscriptions and subscription presentations held in the merchant account. The Claude marketplace plugin that offers this view of recurring payments, through tools that only read data, is Pine Labs Payments Assistant.